Site photos vanished from a drone-inspection agent the same week its developer turned on tool result clearing. The pictures are ordinary PNG files, the model is `claude-opus-5-6`, and the `mcp-client-2026-11-21` header is present.

The photos travel through the MCP connector, a Messages API beta that calls tools on remote Model Context Protocol (MCP) servers. Request and account settings can make the API leave images out even when the files are fine. This can happen when:

- the request turns on tool result clearing;
- the tool returns the image after a fallback model takes over;
- the request includes a tool or MCP server that the API recognizes as a health or finance service;
- the organization or workspace uses customer-managed encryption keys, Access Transparency, or zero data retention.

Tool result clearing is the first setting to revisit. Each omitted photo becomes a `text` block, so the agent should check `type`.